**Q: Can I push the raw PCM bytes from Zoom straight down the socket to AssemblyAI, or do they need wrapping?**

They need encoding and wrapping. According to the Zoom plugin's Linux transcription bot guide (anthropics/knowledge-work-plugins), AssemblyAI expects base64-encoded audio. The example `send_audio` method therefore converts the PCM buffer (the raw audio from the Zoom Meeting SDK) to base64, stores the result under the key `audio_data` in a JSON object, and sends the serialized object over the WebSocket.

```cpp
void send_audio(char* buffer, size_t len, uint32_t sample_rate, uint32_t channels) {
    std::string encoded = base64_encode((unsigned char*)buffer, len);
    json audio_data = {
        {"audio_data", encoded}
    };
    ws.send(audio_data.dump());
}
```

Each message has the form `{"audio_data": encoded}`.